**Q: When is it worth building an MCP integration for Claude on a legacy project, according to Brendan MacLean?**

Build one where Claude needs access to real data. That is the advice MacLean, principal developer of the Skyline protein analysis software at the University of Washington's MacCoss Lab, gives to developers on legacy codebases, and his examples of such data are test results, exception reports and support threads. An MCP integration here is a server that connects Claude to a data source. At the lab, Claude wrote an MCP server in Python that makes possible a daily summary from Claude Code, which shows test failures, exceptions and open support threads and reaches MacLean's inbox each morning.